After a user picks a different model in the road trip planner quickstart (anthropics/claude-quickstarts), the name in the header reflects the API's resolution and not simply the client's request. An override lasts for one session, and the "New trip" action goes back to the stored agent's configured model. The header gets its value from the resolved `agent` snapshot that belongs to the Managed Agents session, specifically from `session.agent.model`.